**One of my custom tools issues refunds, and a person must okay each one. Is that something I hand-roll around Claude Managed Agents?**

Permission policies already handle it. They are Claude Managed Agents settings that decide what happens to each tool call, with three possible treatments: the call is allowed, the call waits for your approval, or the call is checked by the server. Human sign-off on refunds corresponds to the second treatment, where the call is held until you approve it.

Custom tools such as yours are in scope. Permission policies cover calls to the agent's built-in tools, its MCP tools and its custom tools, so one mechanism governs all three kinds.